**Q: I'm adapting the S&P Global tear-sheet skill and noticed files appearing in a temp folder. Where does the Corp Dev version save its query results, and does every query get a file?**

The skill's Corporate Development (Corp Dev) reference, in Anthropic's financial-services repository, tells Claude to write results immediately to intermediate files in `/tmp/tear-sheet/`:

```
/tmp/tear-sheet/company-profile.txt
/tmp/tear-sheet/financials.csv
/tmp/tear-sheet/segments.csv
/tmp/tear-sheet/relationships.txt
/tmp/tear-sheet/valuation.csv
/tmp/tear-sheet/peer-comps.csv
```

Queries and files don't match one to one. `segments.csv` is skipped if no segment data is returned. The valuation query fills two files, with the company's multiples in `valuation.csv` and peer data in `peer-comps.csv`. Ownership data has no file of its own and goes into `company-profile.txt` if it is available.